Players of a crossword app tap a button for a hint of a few words. Since hints are short, the developer set a tight output limit. On Claude Fable 5.2, some taps now produce a blank bubble.

Reading the raw Messages API response explains it. The response holds a `thinking` block, which carries the model's reasoning, has no text after it, and ends with:

```text
stop_reason: "max_tokens"
```

On Claude Fable 5.2, thinking tokens count toward `max_tokens`. When the limit is small, the reasoning can use all of it, and the request stops before the model writes any text.

There are two fixes. The developer can raise `max_tokens` so that it covers the thinking as well as the hint. Alternatively, a lower effort level can be chosen, since the effort parameter controls how deeply Claude Fable 5.2 thinks. Its default is `high`.